**Can I cancel my Claude subscription from my laptop if I bought it on my phone?**

*I signed up for Claude Pro in the iPhone app, but I mostly use Claude on my laptop now. Can I cancel it from there? And do I have to wait for a particular date?*

There is no date to wait for, because a Claude Pro, Max, or Ultra subscription can be cancelled at any time. The place matters, though: you cancel from the platform you signed up on. That means the web version of Claude or Claude Desktop, Claude for iOS, or Claude for Android. Since you subscribed through Claude for iOS, follow the iOS cancellation steps. To avoid the next charge, cancel at least 24 hours before your next billing date.